Multimodel strategies save money on Claude Platform by changing the share of tokens that each model handles. The setup contains a frontier model and a lower-cost model, and each is billed at its own rate. The saving comes from routing: the lower-cost model processes the larger portion of the tokens, so the lower rate applies to the majority of the usage. The frontier model's rate is still charged, but on the smaller remainder of the tokens.